Eraser appears in the Claude marketplace at claude.com/marketplace/plugins/eraser, under the summary "Generate, manage, and update Eraser diagrams and files". The listing describes an integration that connects Claude to a user's Eraser workspace. With it, the user can generate, create, read and update three kinds of content in that workspace: diagrams, documents and files. These operations are carried out directly from Claude.